`claude.ai connectors connect from Anthropic's servers` is part of a message that Claude Code can print when you run `claude mcp add --web`. That command adds a remote Model Context Protocol (MCP) server to your claude.ai account as a connector, and it stops at this message. The fix is to skip the connector route for that server and add it to your Claude Code configuration with `claude mcp add --transport http`.